Ten popular services could be connected to Claude on May 1, 2025: Plaid, Linear, PayPal, Sentry, Square, Asana, Intercom, Cloudflare, Zapier, and Atlassian's Jira and Confluence. Stripe, GitLab and Box were not in that first group; Anthropic named them as examples of companies from which more would follow. These connections were the launch lineup of the Claude feature called Integrations.